Most people who use Claude Code already send only new messages on each turn after the first request, because the feature responsible is enabled for them by default. Its name is message threads, and Anthropic announced it as a public beta on November 2, 2026. Developers who write their own API requests are in a different position and opt in by adding the `thread` parameter and the `message-threads-2026-08-12` beta header.